High costs, sluggish replies and requests that hit context window limits can share one cause in a customer support chatbot built on Claude: every prompt carries all the available static and dynamic context. When the volume of that material is large, sending it in full becomes a burden. The technique to consider here is Retrieval Augmented Generation, or RAG, which can make the chatbot perform better and run more efficiently.